# Code review: managed settings for Windows computers that run Cowork

A Claude Enterprise organization has the HIPAA configuration applied and also uses server-managed settings. Its members run Cowork (local mode), which is Cowork in Claude Desktop on their own computers. An administrator proposes this `managed-settings.json`, holding Claude Code's managed settings, for the Windows fleet:

```json
{
  "cleanupPeriodDays": 60,
  "sandbox": {
    "enabled": true,
    "failIfUnavailable": true
  }
```

**Comment 1: the closing brace is missing.** `cleanupPeriodDays` controls how long an inactive Cowork task stays before Claude Desktop deletes it. When `managed-settings.json` can't be parsed, Claude Desktop skips its deletion check, and nothing is deleted. Dropping the managed value and relying on members carries a similar risk: with no managed value, a member's settings file that can't be parsed or that sets an invalid value also causes the check to be skipped.

**Comment 2: the `sandbox` block breaks Cowork on Windows.** With `sandbox.enabled` and `sandbox.failIfUnavailable` both `true`, Cowork tasks fail with a message starting "Sandbox required but unavailable". Take the block out. The same fix applies to Windows computers that receive these settings through a registry policy. Shell commands from Cowork still run in Cowork's own virtual machine.

**Comment 3: this file is not the only managed source.** Claude Desktop reads server-managed settings for the deletion check and uses one managed source at a time, so an Owner should set `cleanupPeriodDays` there too.

The corrected file is:

```json
{
  "cleanupPeriodDays": 60
}
```